**As far as I know, the Python SDK can only remove an organization user. Is there any call that signs someone out?**

There is. The Anthropic Python SDK has two distinct methods on the beta resource `client.beta.organization.users`. `sign_out(user_id)` signs the user out by sending POST /v1/organizations/users/{user_id}/sign_out, and it returns a `BetaOrganizationUser`. `remove(user_id)` removes the user by sending DELETE /v1/organizations/users/{user_id}, and it returns a `UserRemoveResponse`.

Since the two methods take the same single argument, check the method name carefully: they differ in HTTP verb, path and return type.

```python
# Sign the user out
user = client.beta.organization.users.sign_out(user_id)

# Remove the user
result = client.beta.organization.users.remove(user_id)
```